**EMA commands in `mcpdo`**

`auth/ema-login`, `auth/ema-status` and `auth/ema-logout` are the `mcpdo` commands for enterprise-managed authorization (EMA). You sign in to the identity provider (IdP) once and then connect to EMA servers silently. The `--ema` flag on `connect` treats a catalog entry as enterprise-managed for that connect, overriding its `oauth.enterpriseManaged`.

```bash
mcpdo auth/ema-login
mcpdo connect my-server --ema
```

Because `--ema` needs the entry's OAuth client ID and secret, it cannot be used with an ad-hoc target. `mcpdo` is the experimental MCP Inspector connection client.